**Q: I'm building a small mobile app with Claude on Google Cloud's Vertex AI. Running a backend feels like overkill, so I figured I'd call Vertex straight from the app. That's fine, right?**

No. Never make API requests to Claude on Vertex AI directly from client-side code. Those requests require secret credentials, and credentials placed in client code are visible to anyone.

Have your web or mobile app send the user's input, such as "What is quantum computing?", to a server that you control and secure. That server acts as a secure intermediary: it makes the request to Vertex AI, receives Claude's response, and passes the generated text back to your app. Always route requests this way so the credentials stay out of the client.